To put its model's capabilities where analysts spend the majority of their time, Anthropic announced three product changes on February 5, 2026. More polished first-pass financial models and presentations came through an update to Cowork. Better handling of long-running tasks came through an update to Claude in Excel. Deck building came through a new product, Claude in PowerPoint, released as a research preview in beta. All three were announced alongside Claude Opus 4.6.